**What to write before handling any of Claude's file commands**

Reading a file, writing one and modifying one are basic operations that an application must perform when Claude works on files through the Claude API. A developer starts by wrapping such operations in helper functions, and considers adding backups as well so that a mistake can be recovered from. Command handling, security checks and response processing come afterward. This groundwork is the step called initializing the editor implementation, the first of four for the text editor tool named `str_replace_based_edit_tool`.